A developer maintaining a hotel concierge bot reads about a Claude capability that looks useful and wants to know if it works with the app's `InvokeModel` calls on Amazon Bedrock. Until now the habit has been to send a trial request and see whether it fails.

Claude Platform's feature pages answer the question directly. Find the feature in the Features overview, open its page and read the Availability section. The endpoint that serves the `InvokeModel` and `Converse` APIs appears there under the name Amazon Bedrock (`bedrock-runtime`), and that entry shows whether the feature works on it. The part in parentheses matters because Bedrock also has a `bedrock-mantle` endpoint, which uses the Messages API at `/anthropic/v1/messages`. For some features, such as mid-conversation system messages, the `bedrock-runtime` entry also lists the models that support them.